**When asking for less thinking has no reliable effect**

A developer tells Claude Sonnet 5.5 in the prompt to think less and still sees long reasoning on simple requests. Prompt wording is not a dependable way to cut adaptive thinking (reasoning whose depth Claude chooses per request) on that model, and the same holds for Claude Fable 5.2 and Claude Haiku 5.5. To get less thinking from any of the three, reduce effort.